**`FastMCP` in version 1 of the MCP Python SDK**

`FastMCP` creates the server object in version 1 of the MCP Python SDK. A basic setup imports it, imports `Field` from pydantic for describing tool parameters, and constructs the server:

```python
from mcp.server.fastmcp import FastMCP
from pydantic import Field

mcp = FastMCP("DocumentMCP", log_level="ERROR")
```

Tools are then defined on the `mcp` object with the `@mcp.tool` decorator. Version 2 renamed `FastMCP`, so the first import fails there.